**Fetching a single domain of a Claude Tag bundle**

*I already have the ID of one domain on our Claude Tag bundle and I'd rather not list them all just to look at it. Does the Anthropic TypeScript SDK have a way to grab only that one?*

Yes, the beta `retrieve` method in `bundles.domains` does that. Pass the domain's ID first and a params object second. Below, `client` is the SDK client, `domainID` is the ID you have, and `params` stands for the request parameters:

```ts
const domain = await client.beta.organization.claudeTag.bundles.domains.retrieve(
  domainID,
  { ...params },
);
```

This issues GET /v1/organizations/claude_tag/bundles/{bundle_id}/domains/{domain_id} and returns a `BetaClaudeTagBundleDomain`. The leading positional argument is `domainID`, not `bundleID`, even though the path contains both IDs.